Tasklet's roadmap, as described in Anthropic's case study, rested on the bet that started the company: every model improvement from Anthropic makes the product better without a rewrite. Near-term work included team workspaces, shared agents, and faster and cheaper computer use. CEO Andrew Lee called the longer-term vision the “Cloud Agent OS,” a primary workspace where business users consume other software through agents rather than switching between interfaces.